"How much did the new lineup-commentary feature cost us this week?" asks the product manager of a fantasy-football app. The developer is about to build a small dashboard from her server logs to answer him. Her app calls Claude through Claude Platform on AWS, the offering in which Anthropic operates the models while AWS handles authentication, access control, and billing integration.

That dashboard isn't necessary for a first look. The Claude Console, Anthropic's web interface at platform.claude.com, shows Claude Platform on AWS customers their usage, their cost, and their workspaces. It also offers quota visibility and usage analytics.

The way in is through AWS: she signs in to the Claude Console through the AWS Console. Managing the subscription and billing is a separate job, done in AWS Marketplace.